AI Fluency for Scientists (beta), a Claude Academy course, is made up of 40 lessons. Working through all of them takes about 3 hours in total. The course offers no completion badge, so a learner who finishes every lesson does not receive one. Its subject is how scientists can approach their work in an AI-fluent way.